`--type file`, passed to `ant beta:sessions:resources add`, is still accepted in v2 of the `ant` CLI, the command-line tool for the Claude API that moves to API version `2026-10-21` at version 2.0.0. The flag has become optional on this beta command. Since `file` is the sole value that `--type` can take there, v2 sends it without being told. Existing commands work whether the flag is kept or dropped.